**I uploaded a document to a Claude chat and now want to share the conversation. Does the file go along with it?**

As a rule it doesn't. When you share a Claude chat that has an attached file, the file is left out of the shared snapshot and stays private.

One exception applies to Team and Enterprise plans. There, members of your organization may be able to open the chat's files and continue the chat on their own. A member who continues the chat keeps a copy of its files. So if you're on one of those plans and sharing with colleagues, expect that they may be able to reach the document itself.